**Q: I heard Matillion tests its Maia assistant by having other LLMs check it. True?**

Yes. According to Anthropic's Matillion case study, Matillion built a testing framework for Maia, its Claude-powered data pipeline assistant, that uses three large language models (LLMs) in concert. One model runs Maia, a second plays the role of tester, and a third acts as judge to verify the outcomes. The framework gave Matillion tangible performance measurements. Across sets of scenarios, it tracked three things: the time taken, the accuracy of tool selection, and token consumption.